The memory-versions endpoints of Claude Managed Agents are the way to track changes to individual memories in a memory store, and they have to be polled. Webhooks cannot do this job. There is deliberately no `memory_store.updated` event, and individual memories and memory versions emit no webhook events at all. An environment's self-hosted work items emit none either. The memory store webhooks that exist cover the store as a whole: `memory_store.created`, `memory_store.archived` and `memory_store.deleted`.